At a semiconductor design house, the team behind an internal code-review bot on Claude Platform on AWS has its own analysts and would like them, instead of Anthropic staff, to do the safety reviewing. The admin can't yet make that change.

The setting is Anthropic Human Review, and the ability to switch it off comes with Enterprise Frontier Safeguards (EFS), which is in beta. Once the organization accepts the EFS terms, an Organization Admin is able to turn off Anthropic Human Review.

This matters for setup, because EFS requires your own bucket, and customer-owned storage needs Anthropic Human Review off. People at the organization must then review Safety Cases, so the team should name its reviewers early. Accepting the terms also turns on the Compliance API, which the organization can't turn off itself.